While rebuilding the image that serves her team's Claude Code sessions, a mobile platform engineer created the baked-in repository copy with git's `reftable` ref format. Once sessions start, that copy has no branches or other refs left.

Her runners, the processes that execute cloud sessions in a Claude Code self-hosted environment (public beta, Team and Enterprise plans), use `--use-anthropic-git-proxy`. Under that flag the runner sanitizes the clone's `.git/` directory before each session. It keeps `.git/refs/` and removes the `.git/reftable/` directory, so a clone pre-warmed in `reftable` format loses its refs during that step.

The fix is to rebuild the pre-warmed clone in git's `files` ref format and place it at the path where the runner looks for it, `<base-dir>/<repo-owner>/<repo>`. Under the proxy each session will still begin with a full working-tree checkout, because the runner also deletes the index.